**Q: What was so bad about batching several subscriptions into a single MCP events request?**

The protocol complexity it brings. SEP-3415, the Model Context Protocol (MCP) Events extension proposal created 2026-10-05, keeps one subscription per `events/poll` or `events/stream` request and names four problems that this avoids. A batch would have to coalesce heterogeneous `nextPollMs` values from different subscriptions. It would need result shapes for partial failure, where some entries succeed and others don't. Errors would have to be routed per entry. Duplicate IDs would need handling rules. With a single subscription in each request, none of that machinery is needed, and HTTP/2 multiplexing keeps the separate requests cheap.